**Identifiers pasted from an old spreadsheet**

A property-management firm's developer tests a "log this person out" action with values from a colleague's spreadsheet. One row yields 404, another yields 400.

He is calling the Claude Enterprise Admin API's beta endpoint `POST /v1/organizations/users/{user_id}/sign_out`. A 404 means that his organization has no member with that ID. A 400 has two common input causes: the path value doesn't begin with `user_`, or the request lacks the `anthropic-beta` value. In the second case the error message names the missing value, `admin-user-sign-out-2026-10-08`.

Fetching the ID live avoids stale or malformed values. This Python SDK code needs a key with `read:members` and `write:members`, and the SDK supplies the beta header:

```python
client = anthropic.Anthropic()

users = client.organization.users.list(email="jane@example.com")

for user in users:
    client.beta.organization.users.sign_out(user.id)
```